**Q: Why involve the server at all? Each MCP App widget could grab `Date.now()` when it loads and the latest timestamp wins.**

Load time on the client doesn't reflect the order in which Claude called the tool. When a user reopens a stored conversation, Claude lazy-mounts widget cells as they scroll into view. An older widget can therefore mount after a newer one, and in an election based on client timestamps it would rank as the newest, leaving the wrong copy interactive. For that reason the supersession pattern, which keeps only the latest widget copy active, takes its key from the server: a `{createdAt, seq}` pair minted during the tool call and returned in the result's `structuredContent`.